Two items sit on the to-do list of a developer at an architecture firm: create a storage bucket and set up an encryption key. The firm's internal tool checks building specifications with Claude, and the cloud team can deliver the bucket this week but the key only next quarter. Does the rollout have to wait?

For Enterprise Frontier Safeguards (EFS), which is in beta on Claude Platform, only the bucket is mandatory. Your own encryption key is optional, and a workspace without one uses an Anthropic-managed key, so the firm can proceed with the bucket alone.

An Organization Admin adds both kinds of resource in the same place. Open the Data retention page in the Claude Console (https://platform.claude.com/data-controls/retention) and select **Organization** at the top of the page, then add the bucket there. A key, if the firm uses one, is registered on that page too.